Does a federation rule for Claude Platform MCP tunnels (research preview) have to include every ServiceAccount that the Helm chart uses? It does not. One workload does its job locally with no Tunnels API call, relying only on Kubernetes RBAC that the chart itself grants. It has a ServiceAccount of its own, named from the Helm `fullname`, and that account can stay outside the rule. This workload is the daily certificate-renewal CronJob.